**Q: I set `limit=10` in the Python SDK to grab just ten Claude Tag channels, and my loop printed all of them. Is the parameter broken?**

```python
channels = client.beta.organization.claude_tag.slack_channels.list(
    slack_workspace_id="T01ABCD2EFG", limit=10
)
for channel in channels:
    print(channel.id)
```

It works, but `limit` (`Limit` in C# and Go) is the page size, and it places no cap on the total. The SDK's auto-paginating iterator keeps requesting pages as you loop, and the `ant` CLI does likewise. With cURL or the CLI's `--format raw`, you request each page yourself.

To stop at ten in Python, break out of the loop. The default page size is 20, and every list returns `400` for a value outside 1–100. The Claude Tag API is a beta for Claude Enterprise organizations only.